**Confirm, run, return: the basic approval sequence and its gap**

`user.tool_confirmation` followed by `user.custom_tool_result`, with the tool run in between, is the basic sequence after approving a custom tool call in Claude Managed Agents. It has a gap. If an interrupt closed the call while someone was approving it, a client that does only this still runs the tool. The confirmation's response won't reveal the problem, since a closed call's confirmation returns 200 as well. Only an open call gets your `allow` echoed on the stream, so a client that real users depend on should wait for that echo before running the tool.